A freelance bookkeeper has been asked for a written offer by a dental office. She has no layout of her own and does not know what goes first or what goes last.

The proposal-builder skill in Anthropic's Small Business plugin has a fallback structure for owners without their own template. It runs through ten sections in this order:

1. Header
2. What you asked for
3. What we'll do
4. What's not included
5. Assumptions
6. Investment
7. Timeline
8. Terms
9. Next step
10. Signature block

Her document would open with the names, date and proposal number, restate the office's need, and then define the scope, the exclusions and the conditions behind the price. The price itself arrives sixth, under "Investment". Timing and terms follow, and the proposal closes with a one-sentence instruction and a place for both parties to sign.